Three seasons into running a ski resort's guest assistant, the developer has lost track of what was sent to Anthropic's storage. Trail maps, lift schedules, and lesson brochures were uploaded by different teammates, and the shared spreadsheet meant to log them stopped being updated long ago.

The Claude Files API can rebuild the picture. Alongside uploading files, downloading files created by skills or the code execution tool, and referencing a `file_id` in Messages requests, it has three operations for managing stored files: list, retrieve, and delete.

The developer uses list to see what is stored, retrieve to look at one particular file, and delete to remove last season's schedules. Cleanup takes a deliberate step, because files are retained until they are explicitly deleted or reach their configured expiration. Uploaded brochures cannot be downloaded again, so originals stay in the resort's own storage.